**Reading a mounted secret file into the Claude apps gateway**

Kubernetes Secret volume mounts, Vault Agent and SOPS suit a setup where the secret arrives as a file. The Claude apps gateway can read such a file by absolute path, trim its contents and use them as a `gateway.yaml` value through `${file:/path}`. This works only when the reference fills the whole field, whereas `${VAR}` also expands within a longer string. A file-based database password therefore can't be spliced into `postgres_url`; set `store.password` instead.

```yaml
store:
  password: ${file:/mnt/secrets/pg-password}
```